Fine-grained streaming is chosen tool by tool on Claude Opus 5.6. An application coming from Claude Opus 4.1 or Claude Opus 4.5 that sends the beta header `fine-grained-tool-streaming-2025-05-14` should stop sending it. The developer then identifies the user-defined tools that require fine-grained streaming and sets `eager_input_streaming: true` on every one of them.